Grant-proposal drafts cost more than a nonprofit software vendor expected, and the product manager has already opened a ticket titled "move to a cheaper model." The developer assigned to it suspects the current model is simply working harder on each draft than the job requires.

On the Claude API, the step that comes before a model switch is an effort sweep: running the same sample requests at several values of `output_config.effort` and comparing cost with quality. Effort scales thinking and tool-call depth while the model stays the same, so it tests her suspicion directly. This applies only to models that expose an effort parameter, which she should confirm for the model in use. Lower effort is still a tradeoff of capability for cost, so she judges each level on her eval before she revisits the ticket.